**How many reasoning tokens should the form ask for?**

The admin screen of a chess-coaching site has a numeric box where staff type how many tokens the model may spend reasoning about a position. It was built for an earlier Claude model, and the developer adding Claude Sonnet 5 wonders what number to prefill.

That box reflects extended thinking, the manual mode on earlier Claude models in which the developer supplies `budget_tokens`. The thinking mode listed for Claude Sonnet 5 is a different one: adaptive thinking, where the model decides how much to think and the `effort` parameter steers it.

For Claude Sonnet 5, the screen should therefore offer a choice of effort level in place of a token count. Adaptive thinking is on by default on this model, and `effort` defaults to `high` on the Claude API when staff choose nothing.